**Looking for our oldest registered bucket in the Admin API response and it isn't near the top. How is the list sorted?**

Newest first, so the oldest comes last. The endpoint that lists an organization's customer-owned storage buckets for Enterprise Frontier Safeguards (EFS, in beta) is:

```
GET /v1/organizations/external_storage
```

Without parameters it returns 20 results per page, which means an older bucket may sit on a later page. You have two ways to reach it. Raise the page size with `?limit=`, which allows up to 1,000 per page. Or walk the pages: take the `next_page` value from the response and send it as `?page=` on the following request. Each result is an External Storage, Anthropic's record of a bucket.